**My test agent on self-hosted Claude Managed Agents wrote some junk notes to a memory store. I deleted the session, so those notes are gone too, right?**

They are still there. Deleting a session through the API clears the session and its history from your database, and it doesn't touch what the agent wrote to a memory store. Other leftovers to expect:

- Copies in database backups.
- Logs and traces that were exported.
- The server's record of each model reply, kept for 45 days by default. It holds no conversation content, only IDs and, with single sign-on, people's identifiers.
- On Kubernetes, the session's `/workspace` volume, which can stay after the delete.

The server holds on to the session's ID as well.